An IT support technician is setting up a colleague's laptop and wonders which packages to download and what to compile before an agent can talk to a sandbox health record server. With mcp-server-fhir, the experimental FHIR connector in the anthropics/healthcare repository, the answer is none. The server ships inside the `healthcare` plugin and is wired up through `${CLAUDE_PLUGIN_ROOT}` in the plugin's `.mcp.json`, so installing the plugin is the install step:

```
/plugin marketplace add anthropics/healthcare
/plugin install healthcare@healthcare
```

No build step follows. Node runs `src/index.mjs` straight from the source code, and the runtime has zero dependencies, relying on node builtins only. What remains for the technician is configuration: pointing the server at an EHR by adding an `env` block to its `.mcp.json` entry.